**Resuming a paused code execution turn without losing files**

A long-running turn with the Claude API code execution tool can be paused by the API before Claude finishes. Continuing takes two things in the next request: the paused response, unmodified, and the container ID that came with it. The second item protects the work done so far, because a follow-up that omits the ID starts in a new sandbox container and the files Claude created earlier in the turn are gone. The signal that a response needs this handling is the stop reason `pause_turn`.